Out of habit, Olu begins every shell script with `#!/usr/bin/env` so the interpreter is looked up for him. He is now writing the token script that his fintech team's Linux workstations will use.

That habit doesn't fit a **Helper script** or **OTLP headers helper script** that Claude Code in the terminal runs when it is managed from the Enterprise Admin Console. On macOS and Linux, the first line should give the full path of the interpreter itself, not `#!/usr/bin/env`:

```bash
#!/bin/bash
```

Claude Code checks each script before running it, and the interpreter on the `#!` line is one of the things the developer's account must be unable to change, along with the script, files named in arguments, and the folders above them. Root ownership with mode `755` is one way to meet that.